**Default-deny egress is the operator's responsibility**

Default-deny egress, which limits outbound traffic to an allowed set of hosts, is not something Claude Code can verify or enforce for a self-hosted environment. The operator has to apply it at their own network boundary and repeat that for every environment. It matters because the code a session runs is model-directed and may try to connect to arbitrary hosts. A restriction at the network layer bounds where such attempts can land. Self-hosted environments, which run Claude Code cloud sessions on runners inside your network, are in public beta on Team and Enterprise plans.